A consultancy is moving staff from its Claude.ai organization to a third-party deployment of Claude Desktop. Ruth, who manages the rollout, wants people to bring over chats from the firm's own organization and nothing else, and a reminder email has been her only tool.

Claude Desktop v2.26454.0 (2026-10-06) added `claudeAiImport.allowedOrganizationUuids` for third-party deployments. The key lists the Claude.ai organizations that users may import chat history from. Ruth sets it to a list that holds the firm's organization.

Once the key was set, two limits applied. Users could import only by signing in to Claude.ai, and only from an organization on the list. Importing from a file was turned off. Ruth should tell anyone who planned to load a file that this route closes, and that they need to sign in to Claude.ai with access to a listed organization.